"Thanks, what time is kickoff?" is all that a coach types into a sports league's fixture assistant, yet the Claude Messages API returns a 400 error: `only when the call's tool is a custom tool that the request defines`. The request carries no new tool result. The developer had dropped the `build_fixtures` definition once that slow job finished.

The history is the cause. With async tools, a call that has a running result (`status: "running"`) needs its custom tool defined for as long as that result stays in `messages`, even after the call has ended. The path at the start of the error, such as `messages.2.content.0`, points to the running result, and it can be an old one.

Deleting only the call's late result won't clear the error, because the running result needs the definition too. Restore the `build_fixtures` definition and send it in every later request.